Restaurant menus arrive as photos, and a travel startup's TypeScript job sends them to the Claude API for translation. The job runs as an ES module (ESM). It needs the day's photo, found in the folder it is launched from, and a glossary file stored beside the script. The developer's habit of using `__dirname` is unavailable, because ESM leaves `__dirname` and `__filename` undefined.

Each file gets its own approach. A read relative to the current working directory takes a bare relative path. A read relative to the script needs the script's directory, derived from `import.meta.url`.

```typescript
// Relative to the working directory
const photo = fs.readFileSync("./sample.png");

// Relative to the script
const here = path.dirname(fileURLToPath(import.meta.url));
const glossary = fs.readFileSync(path.join(here, "glossary.txt"));
```

The variable `here` does the job that `__dirname` would have done, and the contents of both files can then go into the Claude request.